A Cowork recording that was interrupted by a screen lock or by the computer going to sleep is kept for an hour and then thrown away. Switching users on a Mac ends the recording in the same manner. Within that hour, the person can pick Done or Discard. This is how Record a skill has behaved since Claude Desktop v6.28899.2, released on 2026-11-19.